An IT developer at an architecture firm maintains a script that manages the firm's Claude organization through the Admin API. It runs on a small cloud machine outside the office. The firm is about to limit Claude access to known networks, and he assumes that back-office scripts won't be affected.

His script can be affected. The beta IP allowlist, which accepts covered requests only from listed IP ranges, extends to two organization APIs: the Admin API and the Compliance API. The condition is the key: calls are covered when they use a key that covers only that one organization. This holds in Claude Platform organizations and in Claude Enterprise organizations alike. If his script uses such a key, he should have the cloud machine's public IP address added to the list, or its requests will be rejected once the allowlist applies.